A startup founder is building an internal tool that calls Claude programmatically. His staff already rely on repeatable workflows taught to Claude in the app, and he wants to know whether his own software can use the same kind of thing without anyone clicking through a settings menu.

Those workflows are called skills, and they are available on the Claude Developer Platform, Anthropic's API. There, skills are used via this endpoint:

```
/v1/skills
```

Anthropic listed the endpoint in its December 18, 2025 skills announcement as the way to get started on the API and pointed developers to its documentation for details. The API route sits beside two others: enabling skills in Settings > Capabilities > Skills in the Claude apps, and installing them from the plugin directory or checking them into a repository in Claude Code.